# Review: a draft plan for four MCP nominations

A contributor drafted this plan for filling roles in the Model Context Protocol (MCP) project.

```text
Process: message sponsors privately, then request access
Alex -> Member: 2 Member sponsors, both from one company
Bo -> Maintainer: 1 Member sponsor, who also approves
Chen -> Core Maintainer: 1 Core Maintainer sponsor
Dana -> Community Moderator: 1 Core Maintainer sponsor
```

**Process: change.** Advancement starts with an issue in `github.com/modelcontextprotocol/modelcontextprotocol`, opened by the nominee or a sponsor from the nomination template and linking the qualifying contributions. Sponsors confirm support in that thread, a 7-day community comment period follows, and the approving body records its decision there. The last step is access, provisioned through `github.com/modelcontextprotocol/access`, together with onboarding.

**Alex: change.** Two sponsors who are Members or Maintainers must come from different organizations. A single Core Maintainer or Lead Maintainer is the alternative. Approval comes when existing Members have not objected within 7 days.

**Bo: change.** A Member cannot sponsor a Maintainer nominee. The one sponsor must be a Maintainer or Core Maintainer, and approval rests with the Core Maintainers as a body.

**Chen: change.** One supporter is too few. A Core Maintainer candidate is nominated by a majority of Core Maintainers and approved by Lead Maintainers, who may instead make a direct appointment.

**Dana: fine.** A Community Moderator, who enforces the Code of Conduct, needs one Core Maintainer or Lead Maintainer as sponsor, and that same person approves the appointment. Confirm that Dana already has Member status, which the role requires.